**Claude's reply has three tool calls in it. How are the three answers packaged?**

As one user message holding three `tool_result` blocks. With the beta types of the Anthropic Java SDK, map each `tool_use` block to a `BetaContentBlockParam`, collect them into a list, and pass the list to `addUserMessageOfContentBlockParams`:

```java
List<BetaContentBlockParam> toolResults = response.content().stream()
    .flatMap(contentBlock -> contentBlock.toolUse().stream())
    .map(toolUseBlock -> BetaContentBlockParam.ofToolResult(BetaToolResultBlockParam.builder()
        .toolUseId(toolUseBlock.id())
        .contentAsJson(callTool(toolUseBlock))
        .build()))
    .toList();

createParamsBuilder
    .addMessage(response)
    .addUserMessageOfContentBlockParams(toolResults);
```

`response` is the `BetaMessage` from Claude, `createParamsBuilder` is your `MessageCreateParams.Builder`, and `callTool` is your own method that runs a tool and returns its result object. `toolUseId(toolUseBlock.id())` labels each result with the ID of the call it answers, and `contentAsJson` supplies the content. The list has exactly one entry per `tool_use` block.